A hobbyist game developer can sign in to Claude Code on his laptop, but on his second machine the browser sign-in keeps stopping. He wants a way in that avoids the browser there.

Claude Code accepts a token or API key in place of the browser. Since he has a claude.ai subscription, the token route applies. On the laptop, where sign-in works, he runs:

```bash
claude setup-token
```

The command prints a token. On the second machine he sets that value as the `CLAUDE_CODE_OAUTH_TOKEN` environment variable.

His teammate has no claude.ai subscription, so her route is different: she takes a key from the Claude Console and sets it as the `ANTHROPIC_API_KEY` environment variable on the machine where she wants to use Claude Code.